# Troubleshooting: `401 authentication_error` about 30 minutes into a self-hosted Claude Code session

**Applies to:** Claude Code self-hosted environments (public beta, Team and Enterprise plans) whose runner launches sessions through a wrapper script.

**Symptom.** A session starts and looks healthy. Roughly 30 minutes later, every API call that uses the OAuth token fails with `401 authentication_error`.

**Cause.** The wrapper put the child, the Claude Code process, in the background with a bare `&`, which severs the child's stdin. That stream is the runner's control channel, and token rotations and session-end signals arrive on it. Cut off from rotations, the child keeps its initial OAuth token until the token's lifetime of about 30 minutes runs out.

**Preferred fix.** End the wrapper with a plain `exec "$CLAUDE_RUNNER_CLAUDE_BIN" "$@"`. It preserves stdin and also file descriptor 3, a pipe from which the runner reads the child's activity signals to drive idle and startup timeouts.

**Fix when backgrounding is required.** If the wrapper has to stay alive, for example to keep a teardown trap, save stdin on descriptor 9 and re-attach it explicitly. Here `teardown` stands for your own cleanup command.

```bash
exec 9<&0   # the runner uses 3, and from v2.1.309 reserves 4 and 5
"$CLAUDE_RUNNER_CLAUDE_BIN" "$@" <&9 9<&- &
CHILD=$!
trap 'teardown' EXIT
wait "$CHILD"
```

**Check the descriptor numbers.** Descriptor 3 must not be closed or reused in the wrapper. Runners on Claude Code v2.1.309 or later also reserve 4 and 5 for the child, with the same rule. A script that saved stdin on 4 or 5 should move to a descriptor from 6 to 9, which earlier versions leave free too. Redirecting the child's stdout is allowed.